**Who delivers new versions to offline Linux devices**

Getting a new version of Claude Desktop on third-party (3P) onto air-gapped Ubuntu devices is the administrator's job. One route is hosting the package in your own apt repository. The other is going through the offline installation procedure again with the new file. This responsibility comes from how the offline Linux package is built: installing it leaves Anthropic's apt repository out of the device's sources, so you supply each release yourself.